Before her design studio adopts a new add-on, an operations lead writes a short internal note listing exactly which actions it exposes. A UX designer has asked to reach the studio's Listen Labs research from Claude, so she needs that inventory.

The Listen Labs plugin's page in the Claude marketplace supplies it under the heading "Tools." There are five:

- `list_studies`
- `get_study_responses`
- `get_response`
- `get_study_analysis`
- `search_across_studies`

She can copy these names into her note exactly as written, taking care to keep `get_study_responses` and `get_response` as two separate entries. Alongside them she can record the listing's description of what the plugin lets a user do directly from Claude: browse Listen Labs studies, pull response data, review study designs, and surface analysis insights.